**Briefing: federal regulators whose feeds need checking**

The Regulatory Source Catalog in Anthropic's claude-for-legal repository supplies the options from which the regulatory-legal plugin's cold-start interview configures the reg-feed-watcher skill. It describes itself as a starting catalog with URLs verified as of May 2026, and it warns that feed URLs change and should be verified when results stop arriving. Several federal entries lack a simple feed address.

**OFAC.** The Recent Actions page at `https://ofac.treasury.gov/recent-actions` covers sanctions designations, general licenses and FAQs. The catalog flags it with a warning because its RSS feed was retired on January 31, 2025. Email through GovDelivery, under the code USTREAS, is the supported push channel, and the page itself offers a browsable list.

**HHS OCR.** For HIPAA enforcement, settlements and guidance, the catalog located no direct RSS. It notes that the HHS-wide press-release feed at `hhs.gov/rss` covers OCR.

**BIS.** Commerce's BIS publishes export control updates, the Entity List and final rules, and the catalog located no public RSS for it. The cleanest list is the Federal Register notices index at `bis.gov/regulations/federal-register-notices`.

**CISA.** Alerts and ICS advisories come in multiple sub-feeds by content type, so the feed URL should be verified on the page.

Other agencies are more direct and need no auth. DOL News Releases arrive at `https://www.dol.gov/rss/releases.xml` for wage/hour, OSHA, OFCCP and EBSA, NIST cybersecurity news arrives at `https://www.nist.gov/news-events/cybersecurity/rss.xml`, and the FCC Daily Digest offers RSS and email for orders and notices along with docket-specific ECFS feeds.